**Short checklist, please: archive in hand to a working self-hosted Claude Managed Agents server on Docker Compose.**

There are four steps. First, extract the release and move into its `compose` directory, replacing `<archive>` with the archive's name minus `.tar.gz`:

```bash
tar -xzf <archive>.tar.gz && cd <archive>/compose
```

Second, create the `.env` file with the stack's secrets next to `docker-compose.yml`, or keep the one from an earlier run. Third, build and start the containers:

```bash
docker compose up --build -d
```

Fourth, ask the server whether it's ready:

```bash
curl -s http://127.0.0.1:8400/cma-server/readyz
```

You're done when the reply contains `"status":"ready"`. Extract with a umask no stricter than `022`, and remember that this stack is for development only.